Before moving an application to the Google Cloud platform that Anthropic operates, sort its dependencies by status. Some are in beta there, such as self-hosted sandboxes. Some are unconfirmed and call for a test, such as Managed Agents webhooks. One is marked as not supported on Claude Models on Google Cloud (Anthropic managed), and that one is MCP tunnels. Any part of the application that depends on them will not be able to use them on this platform.